Claude Platform on AWS is the route by which Managed Agents is available on AWS, according to the deployment guide in Anthropic's commerce-agents repository. It serves the same `/v1` endpoints, using AWS authentication, first-party model ids, and this header:

```
anthropic-workspace-id
```

The commerce-agents deploy script sends neither the AWS authentication nor the header. Anyone taking this route has to follow the platform guide.